User profile handling in Enterprise Frontier Safeguards (EFS) on Amazon Bedrock has special cases. The profile identifies a platform's end customer to Anthropic and is normally created during onboarding.

| End customer | Handling |
| --- | --- |
| Already has a profile and keeps it | Mark it as eligible; don't create one |
| Buys API access from the platform | Set the access type to `passthrough` |
| Serves Claude to their own customers | Use two profiles |

The last case needs two because EFS applies only to that end customer's internal use.